**Raising on an unknown action looks dangerous. Shouldn't the fallback return a string?**

In my Python dispatcher for Claude's `computer_toolset_20260801`, I haven't written `scroll`, and I assumed that an exception would crash the run.

**Answer:** Raise it, and let the caller catch it. The dispatcher ends with:

```python
raise ValueError(f"Unknown or unimplemented member: {name}")
```

The code that walks Claude's `tool_use` blocks wraps that dispatcher, `handle_computer_action`, in `try`/`except`, where `result` is the `tool_result` being built:

```python
try:
    result["content"] = handle_computer_action(block.name, block.input)
except Exception as err:
    result["content"] = f"Error: {err}"
    result["is_error"] = True
    failed = True
```

Claude then receives "Error: Unknown or unimplemented member: scroll" as an error result. Setting `failed` makes the loop skip the turn's remaining actions. A returned string would bypass the `except` branch, leaving the result unflagged and the later actions running.